# How to run a multi-turn chat with Claude in Python

The steps below give Claude a memory of the conversation when you call the Claude API from Python. The example is a returns assistant for a clothing shop.

**Step 1: Set up the client and the system prompt.** Put these lines at the top of your file. The system prompt is defined once, as a constant.

```python
import anthropic

client = anthropic.Anthropic()
SYSTEM_PROMPT = ("You answer questions about returns for a clothing shop. "
                 "Unworn items can be returned within 30 days of delivery.")
```

**Step 2: Write a helper function.** Here it is called `ask`, a name your app chooses. It takes the conversation's list and the new message. Its job is to save every message in the list, send Claude the whole list, and leave existing entries unchanged. When it stores Claude's reply, it stores `response.content`. That value is Claude's whole reply, so every block (each piece the reply comes in) goes into the history.

**Step 3: Start each conversation with an empty list.** Use one list per conversation and pass that same list to `ask` whenever the user writes.

```python
history = []

ask(history, "My rain jacket from order 4821 was delivered on November 2. "
             "It's unworn, but a size too small.")
response = ask(history, "Can I still return it?")
```

**Step 4: Show only the answer.** A reply can hold more than the answer people read, so pick out the text blocks for display.

```python
for block in response.content:
    if block.type == "text":
        print(block.text)
```